**Q: How are buckets described in the EFS Terraform for Google Cloud, and what should I double-check before applying?**

Inside the `anthropic_cms` module block of `main.tf`, the `buckets` map has one entry per region (endpoint group) you chose. The US multi-region entry looks like this:

```hcl
buckets = {
  us = {
    name           = "YOUR_BUCKET_US"
    location       = "us-west3"
    endpoint_group = "us"
  }
}
```

Review `name` and `location` closely. The name must be globally unique, and both values are permanent once the bucket exists. For Enterprise Frontier Safeguards (EFS, in beta) on Claude models on Google Cloud (Google managed), the other regions have set locations too: `europe-west4` for `eu` and `us-east4` for `global`.